A data-warehouse assistant hit an error while pausing for a long export. The conversation it saved ended with a tool call from Claude that had no answer.

The cause was the order of steps in its loop for async tools on the Claude Messages API. There, Claude calls the `wait` tool and the application holds the call, leaving it unanswered until a result arrives or a limit passes. The assistant had appended Claude's response to `messages` before the hold. Appending it only after the hold, together with the results, means that an error during the hold leaves no call unanswered. In Python, with the application's own helpers:

```python
late_results = take_finished(limit)   # the hold
# build first_results for this response's calls, wait included
add_response(response.content)        # stored only now
add_results([*first_results, *late_results])
```

`take_finished` waits for running calls, while `add_response` and `add_results` append to `messages`.